A data analyst at a logistics firm reaches a JSON export through a local Model Context Protocol (MCP) server and wants it uploaded to Anthropic as a file. Her current script reads the resource, writes it to a temporary path and uploads that copy.

The Anthropic Python SDK has a helper that removes the detour. `mcp_resource_to_file`, from `anthropic.lib.tools.mcp`, converts an MCP resource into a form that `client.files.upload` accepts. With an async Anthropic `client` and an initialized MCP client session named `mcp_client`:

```python
from anthropic.lib.tools.mcp import mcp_resource_to_file

resource = await mcp_client.read_resource(uri="file:///path/to/data.json")
uploaded = await client.files.upload(file=mcp_resource_to_file(resource))
```

The MCP helpers need `pip install anthropic[mcp]` and Python 3.10 or later. If a value cannot be converted to a format the Claude API supports, the conversion functions raise `UnsupportedMCPValueError`.